In the admin panel of a crossword-hint app sits a checkbox labeled "skip reasoning" and a number box for how many tokens of reasoning to allow. The developer is adding newer Claude models and wonders which controls still make sense.

Adaptive thinking lets the model decide how much to think, steered by the effort parameter. It is always on for Claude Fable 5.2, Claude Opus 5.6, and Claude Sonnet 5.6, so the checkbox does not apply to them. Claude Sonnet 5.5 and Claude Haiku 5.5 also have adaptive thinking, but it is not marked always on. On Claude Sonnet 5.5, `thinking: {type: "between_tools"}` at `high` effort or below turns off up-front thinking, while `"disabled"` returns a 400 error.

The number box belongs to a separate mechanism, extended thinking, which is the manual `budget_tokens` mode on earlier models.